**Empty tags and a null project ID in a transcript response**

Seeing no tags and no project ID together on a remote session transcript doesn't tell you that the session is outside a project. The Claude Compliance API (Claude Enterprise) never fills in `claude_project_id` in a transcript response; it is `null` every time. To learn whether a project explains `"tags": {}`, find the session through the remote session list endpoint, `GET /v1/compliance/apps/sessions/remote`. For the up-to-date tags of a single session, the transcript response is still the place to look, under `session.tags`.